# Questions and answers: typing `/` in the Claude Code VS Code extension

The prompt box at the bottom of the chat panel in the Claude Code VS Code extension accepts commands that start with `/`. Typing `/` alone brings up entries and switches to select.

**Where do I add a permission rule?** Type `/` and select **Permissions**, or edit `~/.claude/settings.json` directly. Rules are picked up from the same locations that the Claude Code CLI uses, namely your user, project, and local settings files and your organization's managed settings.

**Can I stop extended thinking?** On models that allow it, yes: type `/` and turn off the **Thinking** switch. Extended thinking is the feature that lets Claude reason longer on complex problems.

**How do I reduce clutter in the panel?** Select **Focus view** after typing `/`. Tool calls, their results, and thinking become expandable rows.

**Can I ask something without it joining the conversation?** Type `/btw` followed by the question. It is treated as a side question and adds nothing to the conversation.

**What is the difference between `/copy` and `/export`?** `/copy` copies the latest response; for any other response, hover over it and click **Copy response**. `/export` handles the whole conversation, either copying it as plain text or saving it to a file.

**How do I get back to a response I saved?** Responses are saved by hovering and clicking **Bookmark response**. Typing `/bookmarks` and selecting one lets you reread this session's bookmarks beside the conversation.